A sports analytics team's script treats every archived claude.ai project as finished and stops tracking it. Analysts protest that the scouting project is busier than ever; they moved it to the newer kind of project last week.

That move was an upgrade. Upgrading a classic claude.ai project archives the classic project and creates the upgraded project, a project in the new projects experience with its own ID. An archived classic project might therefore be one that was upgraded, with its new work running under a different ID.

For Claude Platform's project tag endpoints (beta, header `ce-project-tags-2026-10-09`), the developer should check each archived classic project for an upgraded counterpart before dropping it. If one exists, the script adds the upgraded project's ID. No field links the two IDs, so the new one comes from the project's claude.ai URL, the spend CSV, or the Analytics or Compliance API.